A wedding photographer has two complaints about her finances: the routine tasks eat her evenings, and she cannot tell what her account history says about the business. Qonto, the banking and bookkeeping platform, treated these as two separate goals and built an agent for each. According to Anthropic's case study, both agents live in the Qonto app and run on Claude. The operator agent is meant to save time on admin and finance tasks, taking high-frequency work such as preparing payroll transfers and drafting invoices. The analyst agent is meant to turn a customer's Qonto data into insight, and it does so by answering questions about past and present transactions. A batch of invoices would go to the operator, and a question about past spending to the analyst.